# Troubleshooting: No Readable Reasoning in a Claude Extended Thinking Response

**Applies to:** applications that call the Claude API with extended thinking enabled. Extended thinking is the feature that has Claude reason through a problem, in a thinking block, before it gives the final answer.

**Symptom.** A response arrives without the readable reasoning text that the application normally receives. In its place is a redacted thinking block. Code that assumes readable reasoning in every response may crash at this point.

**Cause.** Claude's thinking process was flagged by internal safety systems. A redacted block is what the API returns in that situation, and it appears only sometimes, so it is easy to miss during ordinary development.

**Is the reasoning lost?** No. The redacted content holds the actual thinking in encrypted form. The developer cannot read it as plain reasoning, but the complete message can be passed back to Claude in future conversations without losing context.

**Fix.**

- Handle the redacted thinking block as an expected kind of content, so that its arrival does not crash the application.
- Keep the complete assistant message, redacted block included, when storing conversation history.
- Send that complete message back to Claude when the conversation continues, so the context carries over.

**Reproducing the case.** Waiting for the safety systems to flag a response is unnecessary. For testing purposes, sending a special trigger string forces Claude to return a redacted thinking block. Running that test shows whether the application handles redacted responses gracefully.